At a manufacturing firm, Ingrid looks after an in-house login service with two quirks. Its discovery address differs from the issuer value written in its tokens, and its certificate comes from the firm's own certificate authority. She wants her Anthropic organization to fetch its signing keys anyway.

The `anthropic_federation_issuer` resource in the Anthropic Terraform provider (public beta) covers both through its `jwks` attribute, which sets how signing keys (the JSON Web Key Set, or JWKS) are obtained.

For the address, she sets `jwks.discovery.discovery_base`, a string meant for cases where the discovery URL differs from `issuer_url`. The `issuer_url` itself must still match the token's `iss` claim exactly.

For the certificate, she sets `jwks.discovery.ca_cert_pem`, an optional custom CA in PEM format for TLS verification of the JWKS fetch. `jwks.explicit_url` accepts the same optional `ca_cert_pem`.